Whether an organization's IP allowlist is being enforced, and what the list contains, can both be learned from one Claude API call. Sending `GET /v1/organizations/ip_allowlist` retrieves the allowlist along with its enforcement state. In the beta Organization endpoints, this read operation goes by the name Get IP Allowlist.